`ns_runReport` and `ns_runCustomSuiteQL` are the two NetSuite tools listed by the business-pulse skill in Anthropic's Small Business plugin. When NetSuite is the connected ledger, these tools supply cash, receivables and profit and loss (P&L) figures. The results are the same metrics that the other supported ledgers provide, and they appear in the same place, the Cash & Finance section of the pulse report.